A project manager named Femi has penciled in Monday as the day his company's threat researchers switch from Claude Enterprise to Claude Desktop on a cloud provider. Their verification is expected to be approved the Friday before, and he figures the special model will be usable right away.

His calendar needs more room. On cloud providers, access to the restricted model of the Cyber Verification Program (CVP) follows approval by about five business days, so a Friday approval points to roughly the following Friday. If the company has a committed contract, the process also adds a form and a private offer in the cloud marketplace. Femi should move the researchers' date to at least five business days or so after the expected approval and, under a committed contract, add the form and the private offer as tasks in his plan.